The place where Microsoft Foundry prompts to Claude Sonnet 5.6 get processed is decided by the hosting option of the deployment. Accepting the default has two limits: some features are unsupported, and some Azure subscriptions cannot use it. That default is named **Hosted on Azure**. To make the choice of hosting option, deploy `claude-sonnet-5-6` with **Custom settings**.